"We never enabled scripting, so why did the page's text change?" asks the maintainer of a neighborhood-newsletter agent that gathers events from local websites. The log shows only a navigation, approved automatically, to an address starting with `javascript:`.

The agent runs `claude-opus-5-6` with the TypeScript SDK's browser toolset (beta; Python behaves the same). Keeping `javascript_exec` off closes one route to scripts, not both. A `javascript:` URL in a `navigate` call runs script in the current page regardless of that setting. The `confirm` approval callable sees the call as a plain `navigate`, so one that asks only about `javascript_exec` and `file_upload` approves it.

The driver, the code that operates the browser, must refuse `javascript:` URLs. In Anthropic's example setup, the URL policy (`urlPolicy`, Python: `url_policy`), which checks each `navigate` URL, refuses them before `confirm` runs.